**Reusing one request builder across Claude API features**

Shared code that stamps the same fields onto every Claude API request will break in two places once it adds `thread` for message threads (beta). In one, the item shows up in the results with an `invalid_request_error`; that is Message Batches. In the other, the call fails with status 400, and the fix is to send the whole conversation together with `system` and `tools`, without `thread`; that is token counting.